# Design Note: One Claude Project per Work Stream

**Principle.** A Claude project is self-contained: its chat histories, knowledge base and customized settings belong to it. That makes it a natural container for one ongoing body of work, be it a professional task, a personal goal or a collaborative effort.

**Work that fits the pattern.**

- *New product development.* An eco-friendly water bottle can be managed from ideation to launch, with Claude used for creative ideation and the evolution of the design tracked along the way.
- *Content creation.* Claude generates ideas, assists with writing and maintains consistency across platforms.
- *Course design.* The project organizes course materials, and Claude helps explain complex concepts and improve the content iteratively.
- *Personal finances.* Claude analyzes spending patterns and helps with calculations and planning.
- *Home renovation.* Design ideas, budget calculations, decisions and communications are centralized.

Each case keeps related information in one place for Claude to work with.

**Ownership.** Where projects are shared within an organization, which Claude for Work plans (Team and Enterprise) allow, the person who creates a project holds the highest of three permission levels, above "Can edit" and "Can view." The creator controls everything and decides who sees the project: selected people, or the whole organization if a private project is made visible to it. Changing permissions and removing access are also in the creator's hands.

**Upkeep.** Projects in frequent use can be pinned for quicker access, an action known as starring on earlier versions of the project page. When the aims of the work shift, edit the project details. When the work ends, archive the project or delete it.